A prompt longer than 200k tokens narrows your model choice when you call Claude through Google's Agent Platform. It needs a model with a 1M-token limit, which means Claude Mythos Preview (a research preview for invited customers) or a model from Claude 4.6 onward. The remaining Claude models, including Claude Haiku 4.5, top out at 200k. Those figures are the context window for each group on Claude Models on Google Cloud (Google managed).